**Our interns have a capped workspace. Can they still spend elsewhere?**

*We created a workspace for them on Claude Models on Google Cloud (Anthropic managed), gave it a low spend limit, and granted their IAM roles on our shared Google Cloud project. I figured that fences them in.*

It doesn't. IAM roles granted on the project let the interns use every workspace in that project, including ones with a higher limit or none. The workspace limit restricts only the spend in that one workspace.

To contain the group, give it its own Google Cloud project, then set a spend limit for that project's Anthropic organization in the Claude Console. Even then, recent usage can take a few hours to count, so spend can run somewhat past the limit.